**The deprecated `mode` field of `AgentInput`**

`mode` is an optional field on `AgentInput`, the input type of the built-in `Agent` tool in the TypeScript Agent SDK. It is deprecated, and Claude Code v2.1.212 or later ignores it. The subagent that the tool launches runs in one of two permission modes: that of the parent session, or the `permissionMode` in the subagent's own definition. The subagent inheritance rules decide between them. The field still appears in the type:

```typescript
mode?: "acceptEdits" | "auto" | "bypassPermissions" | "default" | "dontAsk" | "plan";
```